Without a baseline showing an audience's usual rate, a retention send's effect cannot be told apart from what those people would have done regardless, and Claude is instructed to say exactly that. Where the baseline exists, the send is measured by the audience's later behavior compared with it. Acquisition campaigns use a different yardstick, attributed revenue set against spend. This per-shape reading of return is defined in the `marketing-campaigns` skill of the Claude Commerce Agents merchant agent.